**A Cowork plugin inspired by claude-mem**

A native rebuild for Cowork, with claude-mem as the inspiration: this is how one plugin in the Claude marketplace presents its origin. The description comes from the plugin's own listing, which also states its purpose, persistent memory that lasts across Cowork sessions. The plugin that carries this description is Cowork Memory.